Oluwaseun, an operations coordinator, had saved several shortcuts and scheduled tasks in the Claude in Chrome extension. When Claude Code couldn't reach her browser, she suspected the extension was signed in under her nonprofit's organization instead of her employer's, and she reached for the logout button.

She should pause first. Logging out of the Claude in Chrome extension loses the shortcuts and scheduled tasks saved in it. The other fixes for connection errors come first, such as restarting Chrome and Claude Code and then running `/chrome` to reconnect.

If the organization really is wrong, the change goes like this:

1. Run `/status` at the Claude Code prompt and note the `Organization` row.
2. Log out in the extension's settings.
3. Log in again and select the organization that `/status` showed.

The extension and Claude Code then share one organization.